**Inactive Create PR button after a self-hosted session**

A developer finishes a Claude Code cloud session in a self-hosted environment (public beta for Team and Enterprise plans) and finds **Create PR** inactive in claude.ai/code. The button waits for the branch to exist on the remote, and any changes left uncommitted are sitting solely on the disk of the runner, the process executing the session. Anthropic-hosted sessions include a prompt to commit and push that fires when Claude is done responding. Self-hosted runners don't install the piece that delivers this prompt, which is a `Stop` hook.